**HIPAA readiness and Inference hooks rule out message threads**

HIPAA readiness and Inference hooks are organization-level settings, and either one makes message threads unavailable. Message threads are the beta Claude Messages API feature that keeps a conversation on the server so later turns send only new messages. An organization with HIPAA readiness enabled, or with Inference hooks turned on, sends the full conversation without `thread`. On the `thread_unsupported_request` error, `error.details.unsupported` can report these cases as `hipaa` and `inference_hooks`.